A catering business plans a gala with a venue in a Slack channel that both companies share. Claude is off there and manual changes are locked, yet the developer finds the channel in the Claude Tag API's channel list with the guest policy `restrict`.

A channel shared with another organization is a Slack Connect channel, and it has its own rule under Claude Tag read-only mode. Normally, adding Claude to a channel in Slack doesn't set the channel up when Claude is off there. On a Slack Connect channel it can, if Claude can't confirm that a full member of your organization added it. The channel then stores `restrict` as its `guest_policy`. The developer's inventory code should expect such entries. The Claude Tag API is in beta and available only to Claude Enterprise organizations.